A bird-identification app is trying out Claude API access on a one-node Kubernetes cluster. Its pods use namespace `inference` and service account `worker`, SPIRE is running, and the developer needs SPIRE to recognize those pods.

Workload Identity Federation requires a SPIRE registration entry that maps the pod's selectors to a SPIFFE ID, its identity URI:

```bash
# Replace NODE_UID with the node's UID:
#   kubectl get node <node-name> -o jsonpath='{.metadata.uid}'
spire-server entry create \
  -spiffeID spiffe://prod.example.com/ns/inference/sa/worker \
  -parentID spiffe://prod.example.com/spire/agent/k8s_psat/prod-cluster/NODE_UID \
  -selector k8s:ns:inference \
  -selector k8s:sa:worker
```

The two selectors pick out the namespace and the service account. The `parentID` is the auto-generated agent ID of a single node, which suits this trial. It will not cover a larger cluster: for cluster-wide registration, the developer parents the entry to a node alias so that it matches workloads on every node.